**True or False: Five Claims About Claude Haiku 5.5**

*"A request for 'Haiku' means Claude Haiku 4.5."* False. Claude Haiku 5.5 succeeded Claude Haiku 4.5 and is now the default Haiku. It is the fast, low-cost choice for work that arrives in high volume and is sensitive to latency, including classification, routing, extraction and tasks handed to sub-agents.

*"The model has one price."* False. The rate follows the length of the prompt. Up to and including 100K tokens, Claude Haiku 5.5 costs $0.10 / $0.50 per MTok (million tokens). Past that point it costs $0.50 / $2.50, which is five times as much. Its tokenizer, the component that splits text into countable tokens, is newer and reports about 30% more tokens for the same text.

*"A fast model won't think unless asked."* False. Claude Haiku 5.5 has thinking enabled by default. A request that wants none sends `{type: "disabled"}` as its thinking setting, and that is accepted only when `effort` is `high` or lower. The levels run from `low` through `max`, and the default, `medium`, qualifies.

*"Missing thinking text is normal."* True. Claude Haiku 5.5 leaves the text of its thinking out of the response by default. Setting `display: "summarized"` makes summaries of it visible.

*"If it refuses, the server tries another model."* False. Safety classifiers on Claude Haiku 5.5 can end a request with `stop_reason: "refusal"`, and this model has no server-side fallback. Whatever should happen next is for the application to decide.